# How to set up Claude Code on Claude for Teams or Claude for Enterprise

With either plan, the people you invite can use both Claude Code and Claude on the web, while billing and team management stay in one place. For organizations adopting Claude Code, these two plans offer the best experience. Setup takes three steps.

## Step 1: Get the plan

The two plans are obtained differently. You subscribe to Claude for Teams yourself, because it is a self-service plan. For Claude for Enterprise, you contact sales.

Before you decide, compare what each one contains. Claude for Teams suits smaller teams and comes with:

- collaboration features
- admin tools
- SSO (single sign-on)
- billing management
- server-managed settings, for Claude Code configuration that applies organization-wide

Claude for Enterprise builds on that list with three additions: domain capture, role-based permissions, and the compliance API. It is the better fit for larger organizations that have security and compliance requirements. SSO is already part of Teams, so needing SSO alone doesn't call for Enterprise.

## Step 2: Invite your team

Open the admin dashboard and invite the team members who need access.

## Step 3: Have each member install and log in

Every team member installs Claude Code and starts it from a terminal:

```bash
claude
```

At login, they use the claude.ai account that the team admin invited. On Teams and Enterprise, members log in with claude.ai accounts, not with Claude Console credentials, which belong to a separate setup route.